# Counting arguments: a rule for Go SDK v2 union constructors

In Go SDK v2 for the Claude API, the release line that uses API version 2026-10-21, a required field that can hold only one value has no enum type of its own. Several union constructors (helper functions that build one member of a union type) used to accept that enum as a `type_` argument. Each one's fate depends on whether it took anything else.

**It had other arguments.** The constructor survives without `type_`. Five fall in this group:

- `BetaManagedAgentsEventParamsOfUserToolConfirmation`
- `BetaManagedAgentsEventParamsOfUserDefineOutcome`
- `BetaManagedAgentsDeploymentInitialEventParamsOfUserDefineOutcome`
- `BetaManagedAgentsMultiagentRosterEntryParamsOfBetaManagedAgentsAgents`
- `BetaManagedAgentsMultiagentRosterEntryParamsOfBetaManagedAgentsAdvisors`

The two roster constructors end in `Agent` and `Advisor`, with no final `s`, in the latest Go SDK version.

**It had only `type_`.** The constructor is removed. Four fall in this group:

- `BetaManagedAgentsEventParamsOfUserInterrupt`
- `BetaManagedAgentsMultiagentRosterEntryParamsOfBetaManagedAgentsMultiagentSelfs`
- `BetaManagedAgentsCredentialNetworkingParamsOfUnrestricted`
- `BetaOutputBehaviorParamOfCreateNew`

For these four, write the union as a literal and give its field a pointer to the empty struct:

```go
anthropic.BetaManagedAgentsEventParamsUnion{
	OfUserInterrupt: &anthropic.BetaManagedAgentsUserInterruptEventParams{},
}
```

Code that reads responses is affected by the same removal. The constant `anthropic.BetaManagedAgentsAgentMessageEventTypeAgentMessage` is gone, so a switch on the event type matches the plain string:

```go
switch event.Type {
case "agent.message":
}
```

Any variable, struct field or parameter that you declared with a removed enum type must be redeclared with the type that the SDK field now has. For the agent message event that is `constant.AgentMessage`, from the `shared/constant` package, and `constant.ValueOf[constant.AgentMessage]()` returns its value. The JSON sent to and read from the API is the same as before.